Crop advice for a farming cooperative comes from an agronomy app that calls Claude on Amazon Bedrock. The app's shared client picks whichever Region is in its default settings and routes calls through an application inference profile. The cooperative now has its own isolated Bedrock project in `us-east-1`, and the developer wonders how much of the shared client can stay.

The project exists for Enterprise Frontier Safeguards (EFS), which keeps retained prompts and responses in customer-controlled storage, and two routing rules come with it. First, every EFS request goes to the `bedrock-runtime` endpoint in the Region of the end customer's project, so this traffic belongs in `us-east-1` whatever the default says. Second, a request that names an end customer's project can't use an application inference profile, so that part of the shared client has to be skipped. Each request also names both the project and its linked user profile.